# Decision guide: how far members can extend Claude Code in Claude for Government

Claude for Government administrators control member-supplied extensions to Claude Code, which is in early access, through settings on the **Config** page.

## Which marketplaces may members install plugins from?

| Choose **Plugin sources** | When |
| - | - |
| **None** (default) | Members should install from no marketplace. |
| **Approved sources only** | You want to name the permitted marketplaces in an **Approved plugin sources** list. |
| **Any source** | You want to name only the exclusions, in a **Blocked plugin sources** list. |

**Any source** is fully open only when two switches under Integrations are on. With **Let members add plugin marketplaces** off, installs are limited to marketplaces that the **Approved plugin sources** list allows. With **Let members add their own plugins** off, members cannot add a marketplace of their own from a file or folder on their machine.

## Whose hooks should run?

Use **Managed hooks** for a hook that belongs in every member's Claude Code sessions, such as a command that writes an audit record after a tool use. None are set by default.

**Member-added hooks** decides whether hooks and custom status lines from members' own settings or their projects' settings run as well. It defaults to **Blocked**. Blocking leaves managed hooks running, and in Claude Desktop it also leaves hooks inside plugins running.

## What else needs a decision?

The Claude Code category is not the whole picture. **Member-added connectors**, under Integrations, covers the extra connectors members can use in Claude Code, and **Scheduled tasks**, under Product availability, covers scheduling.